A plant that wants a local file for its rate environment variables can use `.env`, since that filename is covered by the repository's `.gitignore`. Rates themselves never pass through files in the repo: none are written there, and no skill looks there to read one. This is how the Claude for Manufacturing plugin, in Anthropic's claude-plugins-official GitHub repository, separates labor, burden and other commercial rates from its repository contents.